**Self-check: event deltas in Claude Managed Agents**

Event deltas are an opt-in beta feature that previews an agent's reply on a stream connection while the model generates it. Try each question before reading its answer.

**1. A team uses Amazon Bedrock rather than the Claude API. Can it show previews?**
Yes, in beta. Amazon Bedrock is one of four supported platforms, alongside the Claude API, Claude Platform on AWS, and Claude Models on Google Cloud (Anthropic managed). All models are covered on them.

**2. A stream request fails with a 400 that mentions `event_deltas`. What should be inspected?**
The values sent in the `event_deltas[]` query parameter. The server accepts `agent.message` and `agent.thinking` and rejects anything else. A request with more than 100 values also returns a 400.

**3. A preview stops at "The repository contains" and no more deltas come, although the connection is open. Is the reply lost?**
No. Under load the server might shed deltas, in which case the client holds an unbroken prefix of the text and receives nothing further for that event. The buffered `agent.message`, emitted when the model request completes, still contains the entire reply. The accumulated fragment must not be treated as final.

**4. Do event deltas have HIPAA eligibility separate from Managed Agents?**
They do not. Managed Agents is ineligible for HIPAA, and that status holds for all of its sub-features, event deltas among them.